Shared regional resources set the reach of an outage in Enterprise Frontier Safeguards (EFS, in beta) on Claude Models on Google Cloud (Google managed). All end customers in a platform's project use the same bucket and key for a given region, so losing either touches every end customer who relies on it and nobody beyond them. For the key, the effect is quick: within about an hour, those customers' requests to any Claude model can be refused until it works again.